Hand edits are off limits once a Claude Enterprise Frontier Safeguards (EFS) S3 bucket has been created with Terraform: its configuration, its policy, the key's policy, the roles and their policies stay as applied. A repeat apply uses the original region and values, apart from `review_expiry_days` and, on a new number from Anthropic, `transcripts_expiry_days`. A directory used for an older setup file is unsafe, since applying there deletes older roles and ends Anthropic's access. Contact Anthropic and touch nothing if your outputs show names without the 20 digest characters, such as `anthropic-efs-ingest`.